**`Client` element in Claude Code mods**

`Client` is a region drawn by a second file of your mod, intended for animation and pointer input. It works in the terminal and the Desktop app. The second file gets no mods API. To reach the mod's hooks it posts data, which arrives as a `ui.message` event. If the file fails to load, draw, or run, the hooks receive a `ui.fault` event, which requires Claude Code v2.1.289 or later.